An aquarium-servicing company has Claude draft visit summaries, and its developer has started sketching two home-made functions, one to save a tank note and one to load it, each with a hand-written JSON schema. None of that schema work is needed. The memory tool on the Claude API gives Claude a directory of files that persist across conversations, and Anthropic defines its interface. One entry in `tools` turns it on, shown here with the Python SDK:

```python
import anthropic

client = anthropic.Anthropic()

message = client.messages.create(
    model="claude-opus-5-6",
    max_tokens=2048,
    messages=[{"role": "user", "content": "Summarize today's visit to the lobby reef tank."}],
    tools=[{"type": "memory_20250818", "name": "memory"}],
)
```

Nothing else goes into that entry. The `name` must be exactly `memory`, so a label such as `tank_notes` is ruled out, and no input schema is supplied. The tool works on all Claude 4 and later models. The application still needs its own handler to run the file operations.